**`project_ids[]` restricts a remote session listing to up to ten projects**

`project_ids[]` is a query parameter of `GET /v1/compliance/apps/sessions/remote`, the Claude Compliance API endpoint that lists remote sessions for Claude Enterprise organizations. It takes 1–10 project IDs and returns only those projects' sessions. Eligible IDs belong to the new projects experience, which List projects marks with `is_coordinated` set to `true`. The API answers with a 400 if the named projects hold more than 5,000 sessions in total, if the call also carries `user_ids[]`, or if its scope is anything other than exactly one organization.